**Why the probe's saved errors look shortened**

Claude API validation messages can repeat values from the request. To keep such values out of shareable results, the preserved-thinking replay probe saves most errors as only an error type and a field path. A 400 from the conversation check, which validates replayed `thinking` blocks on models such as Claude Fable 5.1, is rebuilt from its block path, fixed clause and first-changed-message diagnostic instead of being copied from the server. Read the terminal for the complete wording. This reduction applies to the `--json` output of `drop_block_probe.py`.